**Is the Convex plugin for Claude Code something Convex built, or is it a community project? I'd like to know who is behind it before I install it.**

Convex built it. The plugin's listing in the Claude plugin marketplace on claude.com names Convex as the maker and describes it as the "Official Convex plugin for Claude Code." That means the plugin comes from Convex, not from an independent developer, and Claude Code is the product it is meant for. The same listing includes a link for viewing the plugin's source, so you can read what it contains, such as its bundled Convex skills and its convex-expert subagent for writing code, before you decide to install it.